**Q: My whole day is pulling information out of one app, reworking it in a document, and putting it into another tool. Is there a Claude product meant for someone like me?**

Claude Cowork fits that description. It is for delegating multi-step work to Claude, and it suits knowledge workers whose day is spent moving information between files, apps, and tools. Typical kinds of work include research, documents, and browser tasks. In Cowork, Claude works directly with your files, folders, and apps, so it can read, edit, and produce real outputs across the steps of a job. You describe the task, Claude plans and executes it, and you steer as it goes.